**Q: In a traditional setup, once an alert fires the hard part is done and it's usually a real attack, no? Curious what the Artemis case study says.**

No on both counts, according to Anthropic's case study on Artemis, the cybersecurity startup that built on Claude. In traditional security workflows, it says, a fired detection is followed by hours of manual work. The examples it gives are copying IP addresses into threat intelligence tools, pulling cloud logs, and cross-referencing across systems that aren't connected to one another. After all that effort, most alerts turn out to be benign rather than real attacks.